A subtitle editor's batch script sets its Google project and workspace correctly, yet the command line prints a note naming a different credential. On a teammate's machine the same script stops with an error.

Leftover settings can cause both results when the `ant` CLI is meant to use Claude Models on Google Cloud (Anthropic managed). None of these should be set: an API key, an authentication token, a configuration profile named by `--profile` or `ANTHROPIC_PROFILE`, or any of Anthropic's federation variables. This clears the profile and federation variables:

```bash
unset ANTHROPIC_PROFILE ANTHROPIC_FEDERATION_RULE_ID \
  ANTHROPIC_ORGANIZATION_ID ANTHROPIC_SERVICE_ACCOUNT_ID \
  ANTHROPIC_IDENTITY_TOKEN ANTHROPIC_IDENTITY_TOKEN_FILE
```

If one remains, the CLI can use it instead of the Google Cloud settings. It can also stop, for example when only some federation variables are set or the profile doesn't exist. The note appears when more than one credential is set, and it names the one in use.